Where does the switch for unbuffered tool input go in a Claude API request? It belongs to the individual tool object, at the same level as the three required fields. The `write_file` tool below takes a `path` and a whole file in `contents`, and next to `name`, `description` and `input_schema` it has a fourth top-level key, `eager_input_streaming`. Use it on streamed requests whose client can handle invalid JSON.

```json
{"name": "write_file",
 "description": "Write text to a file",
 "eager_input_streaming": true,
 "input_schema": {
   "type": "object",
   "properties": {
     "path": {"type": "string"},
     "contents": {"type": "string", "description": "Full file contents"}
   },
   "required": ["path", "contents"]
 }}
```